**Q: My manager asked what's the most we could spend in a month if we run the Cookbook's repository reviewer every night. The script has two budget settings and I'm not sure which one matters.**

The follow-up one. In `scheduled_review.py` (Claude Agent SDK, Python), the budget is a runaway backstop, split in two the same way as the turn caps. The baseline review runs under `FIRST_RUN_BUDGET_USD`, and every follow-up runs under `FOLLOW_UP_BUDGET_USD`. A schedule multiplies the follow-up cap, so at the defaults a nightly job's worst month is about 30 × $0.50 = $15, plus the occasional cold rebuild, where the reviewer starts over without a saved session. That is the worst case: the recipe's recorded runs cost a few cents each.